**Schema notes: storing Compliance API local session metadata in a table**

A loader for Claude Enterprise session metadata reads from `https://api.anthropic.com/v1/compliance/apps/sessions/local` with a GET request. It sends the Compliance Access Key in `x-api-key`, sets `anthropic-version: 2026-10-21`, and URL-encodes parameters such as `created_at.gte=2026-07-01T00:00:00Z` and `limit=100`. One entry of the `data` array looks like this:

```json
{
  "type": "compliance_local_session",
  "id": "clls_01HyLqMnOpQrStUvWxYzAbCd",
  "organization_uuid": "9a1e0000-0000-0000-0000-000000000000",
  "workspace_id": null,
  "user": {
    "id": "user_01HqRsTuVwXyZaBcDeFgHiJk",
    "email_address": null
  },
  "product_surface": "claude_code",
  "created_at": "2026-07-08T09:15:43Z",
  "updated_at": "2026-07-08T09:52:10Z",
  "tags": {}
}
```

**Nullable columns.** Allow nulls in `workspace_id` and `user.email_address`. The `tags` object may be empty or hold pairs like `{"cost_code": "CC-4410"}`.

**Shared table with remote sessions.** Local IDs, for sessions on users' machines, begin with `clls_`. Remote IDs, for sessions in the cloud, begin with `cse_`, and their `product_surface` is `cowork_remote`, `claude_tag`, or `claude_projects`. Store IDs as opaque strings.

**Columns worth indexing.** The remote session list accepts user and organization filters, but the local list does not. It returns metadata for all linked organizations that the key can read, so per-user or per-organization views have to be built after loading, from `user.id` and `organization_uuid`. The request itself can be narrowed only by `created_at.gte`, `created_at.gt`, `created_at.lt`, `created_at.lte`, and `updated_at.gte`. No transcript column is needed, as list entries contain no conversation content.

**Loader state.** Beside `data`, the response carries `next_page`. Save it, send it back as `page`, and stop once it is `null`. There is no `has_more` flag and no way to page in reverse. Save the walk's start time as well, because a walk should complete within 24 hours. A cursor used after that still works, yet it is re-evaluated against the current retention boundary and may pass over sessions whose oldest retained activity is close to aging out.